**Q: If I swap my advisor from `claude-opus-5-6` to `claude-opus-5-5`, will I have to change executor models too? And why would anyone make that swap?**

Your executors can stay. In Claude's beta advisor tool, where an executor model consults an advisor model mid-generation, Claude Opus 5.5 can advise the same executors as Claude Opus 5.6. A Claude Sonnet 5.6 or Claude Haiku 4.5 executor, for example, accepts either one.

The reason to swap is data retention. Opus 5.6 is a Covered Model: it requires 30-day retention, as advisor too, unless your organization qualifies to use it with zero data retention, and a request fails if the organization or workspace doesn't meet that. Opus 5.5 is not a Covered Model, which makes it the substitute when you can't meet the requirement.